# Design note: multi-tenant Agent SDK workers in the cloud

**Goal.** Run Agent SDK agents for several tenants so that no agent holds credentials or reaches the internet directly. Claude Code deployments can use the same design.

**Isolation layer.** Workers run as Docker containers under gVisor, which intercepts system calls in userspace. Each host has the `runsc` runtime installed and registered in `/etc/docker/daemon.json`:

```json
{"runtimes": {"runsc": {"path": "/usr/local/bin/runsc"}}}
```

Workers start with:

```bash
docker run --runtime=runsc agent-image
```

The network layer below doesn't depend on this choice. It also combines with the sandbox runtime, plain containers or VMs.

**Network layer.** Agent containers live in a private subnet without an internet gateway. Cloud firewall rules, meaning Security Groups on AWS or VPC firewall on GCP, deny all egress except traffic to the proxy.

**Proxy layer.** One proxy, for example Envoy with its `credential_injector` filter, validates each request, enforces the domain allowlist, injects credentials and forwards to external APIs. All traffic is logged there for audit.

**Identity.** The agent's service account receives minimal IAM permissions. Sensitive access goes through the proxy where possible.

**Why credentials live at the proxy.** Four benefits follow:

1. Agents never see the actual credentials.
2. Permitted endpoints can be held to an allowlist.
3. Every request can be logged for auditing.
4. Secrets stay in one secure location instead of being distributed to each agent.

**Remaining risk.** An agent can still send data to any domain on the allowlist, so the list contains only the domains the agent needs.